A Model Context Protocol (MCP) client usually wants a single resource per request, yet the server's answer arrives as a list. For that reason a Python client takes index 0 from the list and works with that one item, checking its MIME type and reading its text:

```python
resource = result.contents[0]
```

In this line, `result` is the value returned by `await self.session().read_resource(AnyUrl(uri))`, and the list attribute being indexed is `contents`.